Litera, according to its Claude marketplace listing, brings two things into Claude: legal-grade document comparison and a firm's own knowledge. The listing ties these to two outcomes for lawyers. They can negotiate from an exact redline, which shows the differences between document versions, and they can answer client, matter, and financial questions. Both happen without switching tools, the listing says.